**Which namespace the Vault Kubernetes role should trust**

In a Kubernetes deployment of self-hosted Claude Managed Agents, the sandboxes' namespace is `cma`, and that isn't the namespace to bind a HashiCorp Vault Kubernetes role to. The role belongs with the server's own namespace and service account. This matters when the server logs in to Vault with a service account token, which is possible only on an install that you built yourself and whose server pod has one. The server Helm chart supplies no such token. The login method is named `kubernetes`, written under `secret_store` as, for example, `kubernetes: { role: cma-server }`.